"A wrong answer with a clean derivation gets fixed in a minute, while a right answer with no derivation cannot be trusted and so cannot be used." That view, from Rogo's Alex Wang, explains why the finance AI company grades every step of a model's work. Step-by-step scoring is how Rogo sees more clearly how a model actually performs on the research tasks in BigFinance Bench.